**My app compacts after just a few exchanges. I borrowed the token threshold from Anthropic's Python keep-tail compaction example. What did I miss?**

That threshold is a demo value. The example for keep-tail compaction (beta, header `compact-2026-09-04`), which summarizes older turns while resending recent ones verbatim, defines it like this:

```python
# Set this near your real input budget. It is low here so a short conversation compacts.
COMPACT_AT_TOKENS = 2000
```

`COMPACT_AT_TOKENS` is a variable in your own loop: once the conversation's token count passes it and the loop's turn checks also pass, the code sends a compaction request to the Claude API. The figure 2000 is deliberately small so that a brief eight-question conversation triggers compaction. In your application, replace it with a number near your real input budget.